**`org_idp_connection_deleted` (Claude Compliance API activity)**

`org_idp_connection_deleted` appears in the Claude Compliance API feed at GET `/v1/compliance/activities` when an identity provider connection is removed from the parent organization, along with the settings that referenced it. The activity carries `idp_connection_id` for the deleted connection, `display_name` for its name at the time of deletion, and the boolean `directory_removed`, which says whether a directory sync connection was removed with it. An excerpt:

```json
{
  "type": "org_idp_connection_deleted",
  "idp_connection_id": "idpc_01Ab...",
  "display_name": "Main sign-in",
  "directory_removed": true
}
```